**Trimming headers from a request wrapper**

Aisha is tidying a shared HTTP wrapper at a media company on Claude Enterprise. The function that fetches a plugin marketplace sends two Anthropic headers, and she wonders whether either can go.

For Get Plugin Marketplace in the Claude API's Plugins API, the header `anthropic-beta: ce-plugins-2026-09-01` is accepted but not required. Leaving it in does no harm, and removing it is allowed. The rule to respect is that a request without that beta header must send `anthropic-version`, so she cannot delete both.

This call omits the beta header and keeps the version header:

```bash
curl https://api.anthropic.com/v1/organizations/plugin_marketplaces/$MARKETPLACE_ID \
    -H 'anthropic-version: 2026-10-21' \
    -H "Authorization: Bearer $ANTHROPIC_API_KEY"
```

Aisha removes `anthropic-beta` from the wrapper and leaves `anthropic-version` in place.